Diego administers Claude for a chain of furniture stores. He tracks how an add-on is set to be installed on a whiteboard, and he wants his Rust tooling to read, change and clear those choices directly.

The Anthropic Rust SDK offers plugin installation settings at `client.organization().plugins().installation_settings()`, with three methods. To see the current state, Diego calls `list(InstallationSettingListParams)`, which sends `GET /v1/organizations/plugins/{plugin_id}/installation_settings` and returns `Page<PluginInstallationSetting>`. To change one setting, he calls `update(InstallationSettingUpdateParams)`, which sends `POST /v1/organizations/plugins/{plugin_id}/installation_settings/{target}` and returns `PluginInstallationSetting`. To clear one, he calls `remove(InstallationSettingRemoveParams)`, which sends `DELETE` on that same path and returns `DeletedPluginInstallationSetting`.

The method that deletes a setting is named `remove`, not `delete`. Both `update` and `remove` address a single setting through the `{target}` segment of the path, while `list` needs only the plugin.